Registering an Amazon S3 bucket through the Admin API still leaves one task for the Claude Console: getting the setup file and its commands, which the Console fills in with your values. This applies to customer-owned storage in Enterprise Frontier Safeguards, a beta offering. You may build the same AWS resources some other way as long as they match that file. To reach it, an Organization Admin goes to the Data retention page, chooses **Organization** at the top, and uses **Finish setup** next to the bucket, going no further than **Create in AWS**.